**Timeline: An Onboarding Guide in Claude Docs**

Claude Docs is the document tool in Claude Artifacts, the set of things Claude makes for a user in conversation. This sequence places Anthropic's onboarding example alongside the rules for availability and sharing.

**October 15, 2026.** Claude Docs turns on by default, together with Claude Design and Claude Slides, except in HIPAA-enabled organizations. Claude Dashboards and Claude Motion stay off until an admin enables them. Admins manage each tool in Organization settings > Artifacts.

**The request.** Working from a benefits deck and process docs already in Google Drive, the user in Anthropic's example writes:

> Turn our benefits outline into a Field Ops onboarding guide for the hires starting before the portal launch. Show the owner and status for each step, and change the guide when the program does.

**Before sharing.** The guide, like any artifact, is visible only to the person who created it.

**On sharing.** The plan determines the link's reach. A user on Free, Pro, or Max can share with anyone who has the link. On Team or Enterprise, the link stays within the organization unless an Owner or Primary Owner has turned on External sharing in Organization settings > Artifacts.

**When the benefits deck changes.** The user asks Claude to update the guide. The link does not change, so everyone continues to use the one they already have.